A hair salon's booking chatbot should be able to look up appointments and add new ones, and nothing else. The hosted calendar service behind it exposes many more actions, and the developer's workaround is a prompt asking Claude to ignore them.

An allowlist in the MCP connector fits this case. The connector is a beta Messages API feature for remote Model Context Protocol servers, and its `mcp_toolset` entry in `tools` determines which tools are on. The developer turns everything off in `default_config` and turns the chosen tools back on in `configs`, which takes precedence:

```json
{
  "type": "mcp_toolset",
  "mcp_server_name": "google-calendar-mcp",
  "default_config": {"enabled": false},
  "configs": {
    "search_events": {"enabled": true},
    "create_event": {"enabled": true}
  }
}
```

Only `search_events` and `create_event` are enabled. Any tool that is not named falls under the disabled default.